On a Message Batch result read with the Claude API PHP SDK, the property that names the originating request is `customID`. It matters because `resultsStream()` returns entries in any order, which makes an entry's position useless for pairing it with a request. Indexing the results by `$entry->customID` restores the link.

```php
$byId = [];
foreach ($client->messages->batches->resultsStream($batch->id) as $entry) {
    $byId[$entry->customID] = $entry->result;
}

$first = $byId['req-1'];
```

In this example, `'req-1'` is the identifier that was given to a request when the batch was created.